The job-post-builder skill in Anthropic's Small Business plugin has a default interview process for a business under roughly 25 people, suggested when the user does not yet know their own process. Such a business has no recruiter and no skip-level interviewer, so the default is two owner-run stages plus a work sample. The steps are a 20-minute screening call, a working interview, and a short final talk on terms and start date. Claude confirms the default before proceeding.